**`expires_at` on Files API objects**

`expires_at` is the field that file objects report for file expiration in the Files API on the Claude API. Its counterpart on the request side is `expires_in_seconds`, which the developer sets when uploading the file. Both belonged to the current response format as of August 19, 2026, which applied to requests sent without the `files-api-2025-04-14` beta header. Requests to `/v1/files` that still carried the header got the previous format.